Two colleagues both run Claude Code on Fable. Ingrid signs in with a Claude subscription and notices that codebase searches run on Opus. Sam connects through Amazon Bedrock, and his searches stay on Fable. They assume one setup is broken.

Both are working as designed. The searches come from Explore, Claude Code's built-in subagent for searching and analyzing codebases. Explore uses the parent conversation's model, but when the parent runs Fable the connection decides:

* With a Claude subscription, an Anthropic Console account, or an LLM gateway reached through `ANTHROPIC_BASE_URL`, Explore runs on the Opus model that the `opus` alias resolves to.
* On Amazon Bedrock, Google Cloud's Agent Platform, Microsoft Foundry, Claude Platform on AWS, or a Claude apps gateway, Explore stays on Fable.

A user or project subagent named `Explore` overrides the built-in and keeps its own `model` field.